The ZDR eligibility attestation on a Claude user profile is a statement from your company to Anthropic. By setting it for an end customer (one of your own customers), you declare that you established the customer's eligibility for zero data retention (ZDR) in the way your terms require. Where those terms call for records, the mark additionally declares that you hold them, and Anthropic might audit those records.